A pub-trivia hosting app creates its quizmaster agent from an ordered list of models, trying the next one whenever a call fails. The code attaches the same quick-response setting to every entry. In testing, the Opus 4.8 and Opus 4.7 entries at the end of the list both return errors.

That setting is `speed: "fast"`, the fast mode option in the `model` object of Claude Managed Agents (beta). Fast mode has been removed for both Opus 4.7 and Opus 4.8, and sending `speed: "fast"` with either model returns an error.

The developer should stop sending the field for those two models and keep it for the ones that support it. In Managed Agents these are Claude Opus 5.5, on the Claude API and Claude Models on Google Cloud (Anthropic managed), and Claude Opus 5, on the Claude API only. A working fast entry in Python is:

```python
model={"id": "claude-opus-5-5", "speed": "fast"}
```